**A request of mine had a prompt well under 200k tokens, yet the Claude usage report lists it under `200k-1M`. Is that a bug?**

It can be correct. In the Claude API's legacy Messages usage report (`GET /v1/organizations/usage_report/messages`), the `context_window` values `"0-200k"` and `"200k-1M"` label two classes and are not literal token ranges. Each request is classified by comparing its prompt size with its model's own long-context boundary, the same boundary billing uses. If a model's boundary is below 200k, a prompt that exceeds that boundary is reported under `200k-1M`. The filter follows the same rule, so `context_window[]=0-200k` does not return that request. The endpoint belongs to the legacy Usage and Cost API, and new integrations should use `GET /v1/organizations/analytics/usage`.